A cycling club is retiring `example.com` and moving its ride-signup site, which accepts Claude account login, to `example.org`. The volunteer webmaster wants to point the login app at the new homepage now and handle DNS next month.

That order doesn't work. With Sign in with Claude (beta), a new homepage is a change that goes to Anthropic for review, and sending a change for review requires the OAuth app's homepage to be on a proven domain. The club therefore needs to prove `example.org`. The one exception is a change that only removes the homepage or the logo, which needs no proven domain.

Neither route avoids an interruption for members. Adding, removing, or changing the homepage's hostname limits sign-in to the app's test users, and changing it back doesn't lift the limit. For a new hostname, the limit lasts until Anthropic approves it.